Spanner, a Databases plugin in the Claude Marketplace, has the developer tier Verified. The marketplace explains the tier in these words: "Verified plugins come from developers whose identity Anthropic has verified." The label is thus a statement about who the developer is: Anthropic has verified the identity of the developer behind the Spanner plugin, which connects users to Spanner data through natural language.